**`REVIEW-RUN-COMPLETE: cold` from the manual first run**

`REVIEW-RUN-COMPLETE: cold` is the line to expect when you run `scheduled_review.py`, the Claude Cookbook's Python Claude Agent SDK repository reviewer, once by hand before scheduling it:

```
cd /srv/reviewer && . ./reviewer.env && .venv/bin/python scheduled_review.py /path/to/your/repo
```

Cold means that the review starts with no earlier session to resume. This run creates the `.last_review_session` file and the session transcript that every scheduled run resumes. Add the crontab entry as the same user who ran this command, because the transcript lives under that user's home.